**Do zero data retention or customer-managed keys affect file checks?**

*We have zero data retention and customer-managed keys on our Claude Enterprise org. I expect upload checks behave differently for us, right?*

They don't. File checks, the beta Inference hooks feature that sends details of claude.ai uploads to your AI security server, work the same way with zero data retention, and the same way with customer-managed keys. Your server receives the request for a covered upload and returns `allow` or `deny` just as it would without those arrangements. Eligibility is a different question: some organizations, such as those on a HIPAA-ready Enterprise plan, can't use file checks.